**Which vault credential depends on Anthropic-managed egress**

Teams that run Claude Managed Agents (beta) sessions on a self-hosted sandbox lose one kind of vault credential. Swapping a placeholder for the real secret happens as the request exits, and that step needs egress managed by Anthropic. The affected type is `environment_variable`, so a design that relies on such a credential cannot be paired with a self-hosted sandbox.